A finance analyst named Oksana has built a margin percentage for a Power BI table. Each product row looks right, but the subtotal for the category shows a number she cannot explain, and the figure shifts when she filters by region.

The skill aimed at this problem is power-bi-dax-measures, part of the Power BI Skills - Automations.app plugin in the Claude marketplace. DAX is the formula language in which Power BI measures are written. According to the plugin's listing, the skill is for drafting and debugging Power BI DAX measures, filter context, ratios, and subtotal behavior. Oksana's margin is a ratio, the odd category figure is a matter of subtotal behavior, and the change by region concerns filter context, meaning the filters in effect when a measure is calculated. She can get the skill by adding the plugin through the "Add to Claude" link on its listing.